In the client-side tool workflow of the Claude API, Claude decides that a tool is required and asks for it, while the developer's code runs it. That code pulls the tool name and input out of the request, executes the tool, and returns the output to Claude in a `tool_result` content block. The cue to begin is a response whose `stop_reason` is `tool_use`. These steps follow the Claude documentation used in the July 2, 2024 Claude Cookbook guide on retrieval augmented generation (RAG).